Async tools, an optional feature of the Claude API, change what a reply to a slow custom tool call can look like. The application still places a `tool_result` block for the call in the next user message, but that block can have `status: "running"` instead of waiting for the tool to finish. The tool's output is then sent in later messages.